**Prompt caching breakpoints in the Claude API**

Prompt caching in the Claude API works from set breakpoints. The API writes the context up to a breakpoint into the cache, and it checks whether the context matches any prior cache entries. Cached tokens cost less than base input tokens. For that reason, Anthropic's April 2, 2026 article on agent harness design recommended designing the harness, the software scaffolding around the model, to maximize cache hits.